The status response in the Hardware Buddy BLE Protocol is a device's answer to `{"cmd":"status"}`, which the Claude desktop app polls every couple of seconds to populate the stats panel of the Hardware Buddy window. A device can omit any field it does not have, and a negative `bat.mA` means it is charging.

```json
{
  "ack": "status",
  "ok": true,
  "data": {
    "name": "Clawd",
    "sec": true,
    "bat": { "pct": 87, "mV": 4012, "mA": -120, "usb": true },
    "sys": { "up": 8412, "heap": 84200 },
    "stats": { "appr": 42, "deny": 3, "vel": 8, "nap": 12, "lvl": 5 }
  }
}
```